**Where a Claude Code client learns its gateway address**

A Claude Code client that hasn't yet connected to a Claude apps gateway (Anthropic's self-hosted SSO gateway) receives nothing from the gateway's own policy configuration. Instructions for how to log in therefore have to be on the machine beforehand. Administrators deliver `forceLoginMethod` and `forceLoginGatewayUrl` in the managed settings file pushed to each device, rather than in the gateway-side block that serves only connected clients, `managed.policies[].cli`.